A podcast-notes app lets users paste in whole transcripts, and its developer wants to show how large a prompt is before anyone presses Send. So far he has learned the size only by sending the request and inspecting the response afterward.

Token counting in the Anthropic Python SDK answers the question ahead of time. The method `client.messages.count_tokens()` takes a `model` and a `messages` list, and its result has an `input_tokens` value:

```python
from anthropic import Anthropic

client = Anthropic()
count = client.messages.count_tokens(
    model="claude-opus-5-6",
    messages=[{"role": "user", "content": "Hello, world"}],
)
print(count.input_tokens)
```

In the app, the transcript takes the place of `"Hello, world"`, and `count.input_tokens` goes on screen. The response's `usage` property serves a different moment, because it reports the exact usage of a request that has already been made.